To limit Claude.ai imports to particular organizations, an administrator of Claude Desktop on 3P (third-party deployments) supplies their IDs, after which importing works by sign-in alone. An OpenTelemetry collector receives each import's organization ID once `otlpDesktopLogLevel` is `info`. The IDs go in `allowedOrganizationUuids`, a string array inside `claudeAiImport`. Because it only restricts `enabled`, it cannot switch import on, and it has no bearing on `automatic3pImport`. An empty or unreadable list removes the import offer entirely, but a null or an empty string is treated as if the attribute were never set.